A new volunteer joins the food bank where Omar coordinates deliveries, and she needs to reach the Discord bot that connects to his Claude Code session.

The Discord plugin in Anthropic's `claude-plugins-official` repository offers two routes. She can DM the bot, and Omar approves the code it produces:

```
/discord:access pair <code>
```

Alternatively, Omar can fetch her ID himself. He enables Developer Mode in Discord under User Settings → Advanced, right-clicks her, chooses Copy User ID and runs:

```
/discord:access allow <id>
```

Which one fits depends on the current policy. If Omar has already locked the bot to `allowlist`, meaning only listed people get through, the `/discord:configure` skill calls Copy User ID the clean path, with no need to reopen pairing just to add one person.